**`phone:write:user_number` and `phone:delete:user_number`**

`phone:write:user_number` is the Zoom Phone granular OAuth scope listed for Assign a phone number to a user, and `phone:delete:user_number` is the one listed for Unassign a phone number. In the Zoom plugin's `granular-scopes.md` reference (Anthropic's knowledge-work-plugins repository), these two endpoints stand out among the Phone Numbers group: only they show a scope with no suffix alongside the `:admin` and `:master` variants.

```
phone:write:user_number
phone:write:user_number:admin
phone:write:user_number:master
```